Before writing any application code, Ines wants to confirm from her terminal that she can set up lasting notes for the agent she is prototyping for a bookshop.

A single curl command against the Claude API creates a memory store, the named, workspace-scoped container for agent memories. With her API key in `ANTHROPIC_API_KEY`, she runs:

```bash
curl https://api.anthropic.com/v1/memory_stores \
    -H 'Content-Type: application/json' \
    -H 'anthropic-version: 2026-10-21' \
    -H 'anthropic-beta: agent-memory-2026-07-22' \
    -H "Authorization: Bearer $ANTHROPIC_API_KEY" \
    -d '{
          "name": "x"
        }'
```

The key travels as a bearer token in the `Authorization` header. The `anthropic-beta` line is needed because the endpoint is in beta; `managed-agents-2026-04-01` is the other accepted value. The body holds only `name`, the one required parameter. A 200 response returns the new store, including the `id` that Ines will use to attach it to a session.